**What `/loop` won't execute in Claude Code**

When Claude Code's `/loop` fires a scheduled prompt, it runs only skills Claude may invoke on its own. Four kinds of input reach Claude as plain text instead of executing:

* built-in commands such as `/permissions`, `/model`, or `/clear`
* skills marked `disable-model-invocation: true`, including the bundled `/verify` skill
* skills withheld from Claude by a `skillOverrides` setting or a `Skill` deny rule
* MCP prompts such as `/mcp__github__list_prs`